Consider a Claude API classifier that should reply with a single word, so its developer allows only a handful of output tokens. On one of the many Claude models that think by default, thinking can use up that allowance and the response ends with no text. Raising the limit fixes the shortage, and billing follows tokens generated rather than the size of the limit. If fewer tokens are wanted, lower effort usually delivers that. The limit to raise is `max_tokens`.